**My manager bought the Marketplace subscription and handed me the terminal work. gcloud can't locate the `cloudpartnerservices.goog` service when I try to enable it. Did the purchase fail?**

The account you're using is the first thing to look at. During setup of Claude Models on Google Cloud (Anthropic managed), when `gcloud services enable` can't find `anthropic-managed-claude.cloudpartnerservices.goog`, the fix is to run the command as the account that completed the Google Cloud Marketplace purchase. Here, that's your manager's account, so ask them to run this with your project ID in place of `my-project-id`:

```bash
gcloud services enable claude.googleapis.com \
  anthropic-managed-claude.cloudpartnerservices.goog \
  --project=my-project-id
```

The other option is to contact your Anthropic account representative.